After raising `max_tokens` sharply to fit an entire region's history, a game studio's lore generator started failing with `ValueError`. The prompt is fine, and the script still uses a plain `client.messages.create()` call.

The error is a guard in the Claude API Python SDK. The SDK refuses a non-streaming request with a large `max_tokens` when it estimates the request will exceed about 10 minutes, because idle connections drop. Three things suppress the guard: passing `stream=True`, using `messages.stream()`, or explicitly overriding `timeout`.

The studio wants one finished document, so `messages.stream()` fits best. Streaming is the recommended default, and `get_final_message()` returns the complete response:

```python
with client.messages.stream(
    model="claude-opus-5-6",
    max_tokens=64000,
    messages=[{"role": "user", "content": "Write the history of the Ashen Coast"}]
) as stream:
    lore = stream.get_final_message()
```

Choosing `stream=True` on `messages.create()` instead gives raw events with lower memory use, but no accumulated final message.